**Design note: what the Resumable Messages beta changes about stop handling**

Resumable Messages is a beta feature of the Claude Messages API in which one turn can span several requests. Enabling it on a request changes how a client reads `stop_reason`, the field that says why Claude stopped, and the `stop_details` object beside it.

*Paused turns.* A `pause_turn` response means that the server-side loop for server tools reached its iteration limit. With the beta enabled, the client continues it using the response's resumption token. A continuation request that has Resumable Messages enabled but carries no token can fail with a 400 error.

*The presence of `stop_details`.* Outside the beta, `stop_details` is `null` unless the stop reason is `refusal`, where it identifies the policy category that triggered the refusal. Inside the beta, it is present on every response, and its `type` repeats the value of `stop_reason`. Code that treats a non-null `stop_details` as proof of a refusal would therefore misread beta responses, and it should test `stop_reason` directly.

*A further stop reason.* Only requests that enable the beta can receive `server_timeout`. It reports that the API ended the request at or before its server timeout. The `content` array holds just the blocks that were completed, so the client handles the response as truncated.

*Recovery after a timeout.* The client reads the `type` of `stop_details.resumption`. The value `available` means that the object holds a token, and the client resumes the turn with it. Any other value is the case in which the response has no token.